**Q: Is it true that legal risk was the reason the Tahoe Lead Removal Project cared so much about keeping its analysis objective?**

That is the reason organizer Evan Dreyer gave. In Anthropic's case study on the group, which campaigned for lead cable removal from Lake Tahoe, he said: "We needed to maintain complete objectivity in our analysis since any inaccuracies could expose us to legal challenges." Dreyer credited Claude with helping meet that standard, adding that "Claude's capabilities were transformative for creating defensible, fact-based research." Both statements are his own assessment of the work.